The high-freedom level in an Agent Skill consists of text-based instructions that point Claude in a general direction and trust it to find the best route. It applies when multiple approaches are valid, decisions depend on context, or heuristics guide the approach.

```markdown
## Code review process

1. Analyze the code structure and organization
2. Check for potential bugs or edge cases
3. Suggest improvements for readability and maintainability
4. Verify adherence to project conventions
```

Each step names something to examine without prescribing a command to run.